A drop in eval score after a subagent handoff becomes a tool call usually traces to one of three places: how the tool is described, what goes into the call, or what comes out of it. The description can fail to tell the main agent when the tool should be called; the call can omit a fact the subagent requires; and the main agent can pass the result along while dropping the caveats attached to it. These are the usual causes listed under the "Worse" outcome in step 4 of Anthropic's single-agent-loop-kit skill.